An engineering manager at a mapping startup wants to see which teammates in the company's Console organization hold coding-related roles, without reading through the whole membership.

The `roles[]` filter on the Claude API's beta List Users endpoint, `GET /v1/organizations/users`, narrows the list by role. For Console and API organizations it accepts five values: `user`, `developer`, `billing`, `admin` and `claude_code_user`. The manager repeats the parameter for the two she cares about, and members with either role come back (brackets are URL-encoded):

```bash
curl "https://api.anthropic.com/v1/organizations/users?roles%5B%5D=developer&roles%5B%5D=claude_code_user" \
    -H 'anthropic-version: 2026-10-21' \
    -H "Authorization: Bearer $ANTHROPIC_API_KEY"
```

These five values apply to Console and API organizations. Claude Enterprise organizations have their own set, and `user` is the one value that both sets share.